A response from Claude Opus 5.6 occasionally fails to match its schema, even when the request uses strict tool use or structured outputs. On Amazon Bedrock, the mismatch surfaces as an error. Elsewhere it can show up in the response's stop reason, with a value that code written for Claude Sonnet 5, Claude Sonnet 5.5, or Claude Opus 4.1 through Claude Opus 5.5 never received from those models. Migrating code should upgrade to the newest SDK release and expect that value, `schema_enforcement_failed`.